After finishing an online tutorial on working with AI, a paralegal has two reactions. One exercise helped her a great deal, another left her confused, and she wants to tell the people who wrote it.

In Claude Academy, Anthropic's site for learning how to use AI, she can do that through the material itself. According to Anthropic's post of August 20, 2026, every course, tutorial, and use case offers learners the chance to share what worked for them and how Anthropic can improve. Both of her reactions fit: the helpful exercise is something that worked, and the confusing one is something to improve.

Anthropic states the invitation directly: "We welcome your feedback about what learning works best for you." Because the option covers all three kinds of Claude Academy content, she would have the same chance after a full course or a use case.